Mechanics feed a car-diagnostics assistant fault-code readouts and engine photos all afternoon. To stop requests from ballooning, the app cuts the oldest turns, writes its own summaries, shortens earlier tool results after the fact and drops photos once a size cap is hit. Since moving to Sonnet 5.5, it keeps losing earlier reasoning.

All four tricks are edits under preserved thinking, which Sonnet 5.5 has. Truncation, client-side compaction, trimming old tool results later and media dropped by a size cap each change what precedes a `thinking` block, so the block no longer matches its `signature`.

The Claude API's own threshold compaction and context editing never count as edits. The check compares the conversation as the client sent it, so the app can send its full, unaltered history and let those server-side features do the shortening.